Sinéad maintains an open-source static site generator and exempted Git from Claude Code's isolation. Cloning a dependency into her project ran outside the isolation, but cloning a helper into her home folder didn't.

Her setting:

```json
{
  "sandbox": {
    "excludedCommands": ["git *"]
  }
}
```

Claude Code can keep certain Git calls sandboxed despite a `sandbox.excludedCommands` entry. The commands are `git clone`, `git init`, `git worktree add`, `git worktree move`, and `git bundle create`. The trigger is a path argument that is absolute, starts with `~`, or contains a `..` segment.

Under her `git *` entry, `git clone <url> vendor/lib` runs outside the sandbox, while `git clone <url> ~/tools` stays sandboxed. The reason is that a clone writes a whole tree of files, possibly executable ones, wherever its destination path points. The clone that does leave the sandbox still goes through the regular permission flow.